Envelope encryption, as used in Anthropic's customer-managed encryption keys (CMEK), assigns a separate job to each of two kinds of key. Data keys, which are held at Anthropic, encrypt and decrypt your stored data. Your own key, held in your key management service (KMS), encrypts those data keys, an operation called wrapping. To write or read data, Anthropic sends your KMS a request to wrap or unwrap a data key.